**`pods` verbs for cma-dispatcher on the claim path**

`pods`, in the Kubernetes core API group (written `""` in a Role), is a read-only resource for Anthropic's `cma-dispatcher`. The dispatcher runs once per CMA environment per namespace and gives each session a sandbox pod through Kubernetes Agent Sandbox. With `-claim-mode sandbox_claim`, the claim path, its namespaced Role needs get, list and watch on `pods`. The rule includes no create, patch or delete verb.